The `Authorization` header carries the gateway's token when an Anthropic C# v13, Go v2 or Java v3 client calls the Claude API through a gateway and sends its API key separately in `X-Api-Key`. That header must stop at the gateway. The Claude API expects one credential for each request, so the gateway removes `Authorization` before it forwards the call, leaving the API key as the only credential. These SDK releases use API version `2026-10-21`.